**Bubblewrap 0.8.0, Ubuntu 22.04 and Claude Science**

The Linux sandbox of the retired Claude Science desktop app needs bubblewrap 0.8.0 or later. The repositories for Ubuntu 22.04 fall short of that, and those for Ubuntu 24.04 meet it. To see what a machine has, run the binary by its full path:

```bash
/usr/bin/bwrap --version
```

An older release must be upgraded, or a newer copy of your own approved when you can't upgrade. Otherwise `claude-science serve` stops with a `Sandbox unavailable:` message such as `/usr/bin/bwrap is too old`.